**Q: I get tired of explaining how our business works every time I start a new analysis. Does the Motley AI plugin help with that?**

It does. The Motley AI plugin in the Claude marketplace lets users save business context once, so that later analyses reuse the same definitions. This fits with how Motley works in general: it gives Claude a governed semantic layer, made of shared metric definitions, dimensions and table relationships, over a connected business database. According to Motley's listing, Claude answers questions with those definitions instead of writing one-off SQL, so numbers stay consistent and users can see how each one was calculated.